Nothing in a workspace-scoped IAM policy signals that account-level permissions have dropped out on Claude Platform on AWS, because the filtering is silent. A service account allowed `aws-external-anthropic:*` on one workspace ARN still lacks account-scoped actions, workspace creation through `CreateWorkspace` among them. If its job includes enumerating workspaces, add another `Allow` statement with `Resource: "*"` for the action that does so, `ListWorkspaces`.